A newly promoted shift supervisor at a hotel has to give critical feedback to a former peer next week. A list of management courses would only partly help her, because what she wants is to rehearse the conversation.

The Coursera connector for Claude addresses that wish. Its Claude marketplace listing says the connector goes "beyond simple search" by dynamically generating real-world practice scenarios, and it gives professional role plays as an example. Those scenarios are described as grounded in verified learning material. The stated aim is to make active learning a native part of the user's day. For the supervisor, this means practicing a workplace exchange inside a Claude conversation in addition to finding courses about it. Among the connector's listed tools is one named `coursera_roleplay_practice`.